**Getting Claude Code signed in again after an email mismatch**

A developer whose Claude Code CLI showed an email mismatch error needs to authenticate again after the admin aligns the SCIM and SSO emails in Microsoft Entra ID. The check is whether the email at login is the one on the provisioned seat. Members of a Console organization using SCIM run:

```
claude auth login --console --sso
```

On an Enterprise plan with SCIM provisioning, the form without `--console` is the one to use:

```
claude auth login --sso
```